**Conflict (`409`) on a plugin upload. Does that mean my files are already on the server?**

Usually not from that request: a `409` on a Plugins API upload almost never means that the files were stored. The next step depends on the error code.

With `plugin_name_taken`, start by checking whether an earlier attempt of your own created the plugin, since a marketplace normally holds only one plugin with a given name. If the response has `details.plugin_id`, get that plugin. Go on with it if it is yours and its `created_at` is not earlier than your first attempt, allowing for clock differences.

For any other `409`, follow the failure table of the endpoint that you called, Create a plugin or Create a version.